The policy-starter skill is part of the ai-governance-legal plugin in Anthropic's claude-for-legal repository on GitHub. Its job is to draft a firm AI usage policy by working from published model policies and adapting them to the team's practice profile, the file that records the team's AI role, commitments and governance setup. The skill describes itself as a research-and-synthesis tool. What it hands back is a draft that an attorney reviews and adopts, and it does not present that draft as a finished policy.